Installation succeeded, and now a hardware store chain's developer needs an address to give Claude for the paint-matching server. The in-cluster hostname is the obvious guess, but it is the wrong one.

For an MCP tunnel on Claude Platform (research preview) deployed with the Anthropic Helm chart, the address is `https://<route>.<your-tunnel-domain>/<path>`. The route is a key under `gateway.config.routes`, and the path is wherever the upstream MCP server serves. Suppose the values contain:

```yaml
gateway:
  config:
    routes:
      paint: http://paint-mcp.internal:8080
```

If that server answers at `/mcp`, the URL is `https://paint.<your-tunnel-domain>/mcp`. Anthropic's sample server, routed as `echo`, gives `https://echo.<your-tunnel-domain>/mcp`.

Putting the URL in a Messages API request or a Managed Agent session tests the deployment end to end, starting from Anthropic's side.